With no configuration at all, only one person can reach a Claude Code assistant over iMessage: the owner, texting themselves from any device signed into their Apple ID. A friend's text is blocked until that friend's handle address is added, for example:

```
/imessage:access allow friend@icloud.com
```

These are two separate rules of the Claude Code iMessage channel plugin. The first is self-chat, which skips the access gate. The second is the default `allowlist` policy, which applies to every other sender.